**Our release checklist asks me to mark each dependency as stable or beta. We summarize old conversation turns and keep Claude's reasoning in the newer ones. How do I mark that?**

Mark it as beta. On Claude Platform the feature is called compaction and preserved thinking. The API replaces older messages with a summary, and the thinking blocks in the turns you keep after that summary can stay valid when you send them back. You use it through the Messages API with the beta header `compact-2026-09-04`. It runs only on select models, so record the model name on the checklist too. The Claude API supports nine, including Claude Opus 5.6 and Claude Sonnet 5.6, and some cloud platforms support fewer.